A piano teacher plans her lessons in NotePlan on a Mac. Students reschedule often, and she asks whether a plugin for her notes app stops at notes or also reaches her appointments and the nudges that she sets for herself.

The answer comes from the Claude marketplace listing for Noteplan, an MCP server (a provider of tools) for interacting with the NotePlan app on macOS. According to the listing, the server can "Manage calendar events and reminders via native macOS integration." Two kinds of item are covered, calendar events and reminders, and the stated route to them is integration with macOS itself. For the teacher, a moved lesson is a calendar event and a prompt to order sheet music is a reminder, so both fall within what the listing describes. The plugin is found at claude.com/marketplace/plugins/noteplan.